**Fewer lost results from long Claude in Chrome calls**

Finished results could be lost when a lengthy Claude in Chrome call took more than 90 seconds to respond. To make that happen less often, Claude Code version 2.1.326 (November 16, 2026) raised the allowance to 150 seconds. The extended window applied to long `browser_batch` calls.